**API request retries in Claude Code 2.1.286**

The retry logic for failed API requests was changed in Claude Code 2.1.286, dated September 30, 2026. From that version, a single limit applied to a whole model call. With retry settings left at their defaults, a model call that kept failing sent at most 14 requests. The number 14 is tied to those defaults and describes the ceiling for one failing call.